**`aws-actions/configure-aws-credentials@v4` in a Claude Code Bedrock workflow**

`aws-actions/configure-aws-credentials@v4` is the step that signs a Claude Code GitHub Actions workflow in to AWS for Amazon Bedrock. It takes the IAM role ARN from the `AWS_ROLE_TO_ASSUME` secret and exports `aws-region` as `AWS_REGION` for the rest of the job. Replace `us-west-2` with your own region. The Claude step follows with `use_bedrock: "true"` and the model, using a token from an earlier custom GitHub App step whose id is `app-token`.

```yaml
- name: Configure AWS Credentials (OIDC)
  uses: aws-actions/configure-aws-credentials@v4
  with:
    role-to-assume: ${{ secrets.AWS_ROLE_TO_ASSUME }}
    aws-region: us-west-2

- uses: anthropics/claude-code-action@v1
  with:
    github_token: ${{ steps.app-token.outputs.token }}
    use_bedrock: "true"
    claude_args: '--model us.anthropic.claude-sonnet-4-6'
```